**Q: Aren't "Low Confidence" and "Unable to Determine" basically the same thing in the customer-research skill?**

They are distinct levels. In the customer-research skill of Anthropic's customer-support plugin, Low Confidence still comes with a best assessment. It applies when the answer is inferred from related information, when sources are outdated or potentially unreliable, or when they contradict each other, and Claude is told to say the answer should be verified before sharing with the customer. Unable to Determine applies when no source holds relevant information or the question needs specialized knowledge the sources lack. Claude then points elsewhere: "I couldn't find information about this. I recommend reaching out to [suggested expert/team] for a definitive answer."